**Q: How do I pin one particular participant's video in a tile? I'm using Custom UI mode in the Zoom Meeting SDK for Windows.**

Use a normal element, `VideoRenderElement_NORMAL`. As the partner-built Zoom plugin in the anthropics/knowledge-work-plugins repository explains, it shows one specific participant's video, and you must call `Subscribe(userId)` to bind it to that user. Resolution is set with `SetResolution()`.

```cpp
IVideoRenderElement* pElement = nullptr;
pContainer->CreateVideoElement(&pElement, VideoRenderElement_NORMAL);
INormalVideoRenderElement* pNormal = dynamic_cast<INormalVideoRenderElement*>(pElement);
pNormal->Subscribe(userId);
pNormal->SetResolution(VideoRenderResolution_360p);
pNormal->SetPos(rect);
pNormal->Show();
```

Here `pContainer` is the video container. After the cast to `INormalVideoRenderElement*`, the calls subscribe to the user, pick a resolution (`VideoRenderResolution_360p` in this example), place the element and show it. The required subscription sets it apart from the active speaker element, which follows the current speaker without one.